Two assumptions are unsafe when planning to use an organization's own key on Claude Platform. The first is that an unlisted research preview or beta feature has its data encrypted with that key; it might not. The second is that the published list of disabled or changed features is complete; it isn't exhaustive. Reviewing that list with the team belongs ahead of setup for customer-managed encryption keys (CMEK).